**What service name do I sign with on Claude Platform on AWS? My signer currently has `bedrock` hard-coded.**

Change it to `aws-external-anthropic`. That string is both the SigV4 service name and the IAM action namespace for Claude Platform on AWS. On Amazon Bedrock the equivalent is `bedrock` for the `bedrock-runtime` integration and `bedrock-mantle` for the `bedrock-mantle` one.

Your IAM policies need the same update: they must allow actions in the `aws-external-anthropic` namespace, plus two STS actions that the platform also calls for.

If any of your services authenticate with an API key, their Amazon Bedrock API key has to be replaced too. They need a new Claude Platform on AWS API key, together with the IAM permissions to use it.